**Could a Claude model vanish overnight?**

*First time building on the Claude API. Nervous that a model gets pulled with no heads-up. How would I even hear about it?*

For publicly released Claude models, Anthropic gives a minimum of 60 days' notice before retirement, the point at which requests to the model start failing. The announcement appears on Anthropic's model deprecations page. Customers with active deployments of that model on the Claude API also receive an email from Anthropic.

The email is tied to Claude API usage. If you later reach Claude through a cloud platform, don't count on a message in your inbox, even when Anthropic operates that platform, as it does with Claude Platform on AWS and Microsoft Foundry. Look up which retirement dates apply to your platform instead.